Whether or not model training is involved makes no difference to the legal bases that Anthropic cites for using study, survey, or interview data in research and in improving its Services. In each case the bases are scientific research, legitimate interests, and consent, with consent applying where it was requested at the point of collection. This pairing of purposes for Study Participation Data comes from the Supplemental Anthropic Interviewer Privacy Policy.